**Q: I saw Anthropic has a webinar for CISOs about rolling out Claude. Who presents it, and is it only useful if we're starting from zero?**

It is meant for more than first-time deployments. "Enterprise Readiness: A CISO's Guide to Deploying Claude" is an on-demand Anthropic webinar aimed at two kinds of organization: those standing up Claude Enterprise for the first time, and those expanding from chat into Claude Code and agentic workflows.

Dor Fledel, who works in Product at Anthropic, and Belinda Neal, Anthropic's Managing Director for Financial Services, walk through what a successful enterprise rollout looks like. Isaac Payne, from Enterprise & Solutions Marketing at Anthropic, is also listed as a featured speaker.